A hobbyist running a home-brewing recipe agent prefers shell to SDK code, so `ant beta:worker poll --on-work` spawns her script for each claimed job, and the script starts a container. She assumed the session's credential would already be in the script's environment.

For Claude Managed Agents (beta) on a self-hosted environment, the `ant` CLI does not set `ANTHROPIC_WORK_SECRET` for the spawned script. It supplies the work-item JSON on stdin, and the script extracts the secret from there:

```bash
ANTHROPIC_WORK_SECRET="$(jq -r '.secret // empty')"
```

She then passes that variable into the container. It is the per-session credential that the worker inside uses, so it goes only to the sandbox serving that session and never into logs. `ANTHROPIC_ENVIRONMENT_KEY` is no substitute, because it gives access to every session in the environment. Running on the secret alone needs `ant` CLI 1.32.0 or later.